The real webhook secret (`whsec_...`) is issued only when the deployed URL is registered, so the claude-quickstarts Cloudflare Containers demo sets that secret twice. The first value is any placeholder, set before `npx wrangler deploy` alongside `ANTHROPIC_ENVIRONMENT_KEY`; by then `npm install` has run and `wrangler.toml` holds the `env_...` ID as `ANTHROPIC_ENVIRONMENT_ID`. Deploying prints a URL, which goes into the Console under Manage -> Webhooks for `session.status_run_started`, in the environment's workspace. The issued value is then stored with:

```sh
npx wrangler secret put ANTHROPIC_WEBHOOK_SECRET
```